`MATCH` and `MISMATCH` are the two results that `prefix_diff.py`, the Python diff script for migrating to preserved thinking on the Claude API, gives each pair of consecutive captured requests. Preserved thinking, used by models such as Claude Fable 5.1 and Claude Haiku 5.5, requires replayed thinking blocks to match the conversation that produced them. A `MISMATCH` arrives with a verdict phrased in the API's own vocabulary. A system prompt that was re-rendered between two requests produces one like this:

```text
kind=system_changed; pattern=system_rerendered; sections=system; changed_validated=system.0
```